A research-summary tool has long named its backup model explicitly, so that a request declined by `claude-fable-5-2` gets another attempt. A developer decides to replace the list with the single word `"default"` and wonders whether the June beta string in the code can stay.

It can't. The Claude API's server-side `fallbacks` parameter, which re-runs a refused request on another model, has two forms with different beta requirements. The array form, `fallbacks: [{ model: "claude-opus-4-8" }]`, takes `server-side-fallback-2026-06-01` or `server-side-fallback-2026-07-01`. The scalar form, `fallbacks: "default"`, needs `server-side-fallback-2026-07-01`. Any other `server-side-fallback-*` value returns a 400, so a mistyped date fails the request. The updated TypeScript SDK call:

```typescript
const response = await client.beta.messages.create({
  model: "claude-fable-5-2",
  max_tokens: 16000,
  betas: ["server-side-fallback-2026-07-01"],
  fallbacks: "default",
  messages: [{ role: "user", content: "..." }],
});
```